**Decision guide: choosing a control in a data-explorer playground**

A playground, in the Playground plugin for Claude Code, is a single HTML file with interactive controls, a live preview and a prompt to copy. The plugin's data-explorer template, used for data and query building, matches each kind of user decision to a kind of control. Start by identifying what the user has to decide.

- **Is the user picking from items that are already available?** Use clickable cards or chips. Table names, columns and HTTP methods are the template's examples.
- **Is the user adding a filter or condition?** Provide an Add button that creates a row of dropdowns plus an input. The example is a condition of the form "WHERE column op value".
- **Is the choice a join type or an aggregation?** Put a dropdown on each row, with options such as INNER/LEFT/RIGHT or COUNT/SUM/AVG.
- **Is the user setting a limit or offset?** Use a slider, for example a result count of 1–500.
- **Is the user ordering results by a column?** Pair a dropdown with an ASC/DESC toggle.
- **Is it a feature that is simply on or off?** Use a toggle, as for "show descriptions" or "include header".

After the controls are chosen, they need a place in the panel. The data-explorer template groups them under six headings, listed in this order: source/tables, columns/fields, filters, grouping, ordering and limits.